Someone who wants to search a catalog of sounds and assemble stacks of them from within Claude can find that capability on the Claude marketplace. The entry that offers it is Splice, which is added to Claude from its marketplace page. The catalog being searched is Splice's own, and the stacks are groups of sounds that complement one another.